**ZDR and the Managed Agents toolset: yes or no?**

No, with a single exception. Claude Managed Agents, including its built-in agent toolset, is not eligible for zero data retention (ZDR). The one case carved out is self-hosted Managed Agents under Legacy ZDR. Both parts of that condition matter: the deployment is self-hosted, and it falls under Legacy ZDR. Any setup outside that description should be treated as not ZDR eligible.

Keep in mind how the product stores work, too. Managed Agents sessions are stateful resources, and their transcripts persist until you delete them. The feature is in beta, and the exception concerns ZDR only: Managed Agents is not HIPAA eligible in any of its sub-features.